**Q: I'm writing alerts for sandbox restrictions and matching on 403 for everything in the Files API. Will that catch it all?**

It will miss uploads and downloads. When code in a `limited` cloud sandbox of Claude Managed Agents (beta) uses a key owned by another organization, file upload and download requests come back as 404. The other Files API requests come back as 403. An alert that watches only 403 would therefore overlook the blocked transfers, and a 404 in that setup may reflect the restriction, so match on both codes. These errors are tied to keys from an organization other than the session's, and they reach sandboxes in stages from December 14, 2026.